Circle Skills, a Claude marketplace plugin for building stablecoin apps, lists among its skills accept-agent-payments, agent-wallet-policy, bridge-stablecoin, fund-agent-wallet, pay-via-agent-wallet and recover-eco-funds. In that order, they deal with charging for an API or other resource in USDC, viewing the spending caps on a Circle agent wallet, building USDC bridging, funding an agent wallet, paying for services automatically in USDC, and recovering USDC from legacy Eco deposits.